**My project runs on LuaJIT, and a couple of older scripts target Lua 5.1. I'm assuming the Lua LSP plugin for Claude Code handles both. Is that right?**

Yes, both are supported. Lua LSP, the Claude marketplace plugin that connects Claude Code to the Lua Language Server, supports Lua 5.1 through 5.5 as well as LuaJIT. Your 5.1 scripts sit at the low end of that version range, and LuaJIT is named explicitly in the plugin's listing alongside the numbered releases. If you later move some of the code to a newer release, anything up to Lua 5.5 still falls within the stated range.